**Do I need my own map of previews?**

Whether application code has to remember which in-progress preview belongs to which event depends on the SDK language used with Claude Managed Agents (beta). A TypeScript, PHP, or Python developer maintains that lookup: on each `event_delta`, a streamed text fragment, find the entry for the previewed event's `id` and let the helper fold the fragment in. Someone working in C#, Ruby, Java, or Go can skip the map, because the accumulator helper there already sorts previews by `id`. Go and C# name that field `ID`.